**Checking a Claude Code mod's slash command from the shell**

To confirm that a mod's command responds, there is no need to start an interactive Claude Code session and type it. The command can be passed as the prompt of a non-interactive run, with the mod's directory loaded for that run. The example mod `first-mod` answers `/tally` this way with `first-mod: Claude has made 0 tool calls since this mod loaded`. The form is `claude -p` plus `--plugin-dir`, on Claude Code v2.1.287 or later:

```bash
claude -p "/tally" --plugin-dir ./first-mod
```